An engineer at a logistics company has packed forty shipments, each with its full tracking history, into the small card that his tool shows in a Claude conversation. Dispatchers who only wanted to know how many deliveries are late have to hunt through all of it.

His tool is an MCP App, an interactive interface that appears within Claude's conversational flow. The design guidance for MCP Apps is to reveal complexity progressively, which means showing it only when users need it. The inline card might show a summary, and fullscreen mode can offer the detailed view.

For the dispatchers, the inline card could carry the count of late shipments and the few most urgent ones, while the complete table with tracking histories moves to fullscreen mode. Adding a scrollbar inside the card is not the fix, because nested scrolling is a pattern to avoid and inline cards should auto-fit their content height.